**What ships inside the WooCommerce Customer Support by Chatway plugin?**

One connector and six skills. The connector is named Chatway, and it connects to mcp.chatway.app. The skills shown on the plugin's Claude marketplace page are:

- chatway-ai-reply-assistant, for drafting and sending customer replies
- chatway-connect-channels, for connecting messaging channels and email to a Chatway inbox
- chatway-customer-context, for understanding a customer's history before responding
- chatway-real-time-events, for subscribing to Chatway MCP Events and handling event callbacks
- chatway-smart-routing, for sending conversations that need a person to the right support agents
- chatway-support-insights, for finding recurring issues, support trends and knowledge gaps